During a code review, a security engineer notices that his team's agent accepts any login-service settings file that parses as JSON. He asks what stops a hostile site from serving a file that claims to speak for someone else.

The Model Context Protocol (MCP) specification 2026-07-28 requires a check for this case. After retrieving an authorization server metadata document, MCP clients MUST validate it as required by RFC 8414 Section 3.3 or OpenID Connect Discovery Section 4.3. The `issuer` value in the document MUST be identical to the issuer identifier that the client used to construct the well-known URL. If the two differ, the client MUST NOT use the metadata.

For example, a document fetched from `https://attacker.example/.well-known/oauth-authorization-server` that contains `"issuer": "https://honest.example"` MUST be rejected. The team should keep the issuer identifier it started from, compare it with the returned `issuer`, and discard the document on any mismatch.